**`result: "allow"` versus `result: "deny"`**

`result` on a `user.tool_confirmation` event determines what happens to a paused tool call in Claude Managed Agents (beta). With `"allow"`, the tool runs. Custom tools differ in who does the work: your application executes an allowed custom tool and sends its result. With `"deny"`, the tool does not run, and the agent gets a tool result stating that the call was rejected, with your `deny_message` included. The session continues after you have resolved every blocking call.